A legal operations manager, Tomás, supports several lawyers who use the corporate-legal plugin from Anthropic's claude-for-legal GitHub repository. One of them asks whether the setup interview is a one-time step or something to come back to.

The plugin's cold-start-interview skill, run with `/corporate-legal:cold-start-interview`, names several occasions for use:

- on a fresh install of the plugin;
- when the plugin's CLAUDE.md, the file that holds the user's practice profile, still has `[PLACEHOLDER]` markers;
- when starting a new deal;
- to re-check integrations;
- to refresh a module, meaning one practice area such as M&A or Board & Secretary.

Tomás can therefore tell his colleague that the interview is used at first install and again later, for example when a new acquisition begins or when her board practice has changed and that module needs updating.